**Q: We stopped using EFS for our own work long ago. That history is irrelevant now that we want to offer it to customers, isn't it?**

It still counts. On Claude Platform, the extra check covers any organization that has Enterprise Frontier Safeguards (EFS) only for the company's own use, and equally one that once had it that way. Before you continue setting up EFS for customers in that organization, have your Anthropic account team confirm that you can offer it to them. A company without an account team should reach the Anthropic sales team at claude.com/contact-sales instead. The check belongs to step 2 of the setup, ahead of connecting a bucket or creating the EFS workspace.